**Balancing meaning-based and keyword search**

An analyst-turned-developer at a parts distributor sees two kinds of questions in his Claude assistant. Some are loose paraphrases, and others quote an exact part name. Each of his two search methods handles only one kind well, so he switches between them by hand.

Hybrid search removes the switching. The Python function `retrieve_advanced` in the Claude Cookbook guide "Enhancing RAG with contextual retrieval" (September 13, 2024) combines semantic search from `ContextualVectorDB`, the store of contextual embeddings, with BM25 keyword ranking in Elasticsearch. Semantic search captures paraphrases, while BM25 catches exact terminology.

```python
def retrieve_advanced(
    query: str,
    db: ContextualVectorDB,
    es_bm25: ElasticsearchBM25,
    k: int,
    semantic_weight: float = 0.8,
    bm25_weight: float = 0.2,
):
```

The defaults give 0.8 to semantic search and 0.2 to BM25. Both weights are tunable, so he can experiment with a higher `bm25_weight` on his own queries.